The Code of Conduct in Anthropic's anthropics/claude-code-action repository gives five examples of behavior that contributes to a positive environment. They are demonstrating empathy and kindness toward other people; respecting differing opinions, viewpoints and experiences; giving and gracefully accepting constructive feedback; accepting responsibility for mistakes, apologizing to those affected and learning from the experience; and focusing on what is best for the overall community, not just for individuals.